`low`, `medium`, `high`, `xhigh`, and `max` are the effort levels of Claude Fable 5.2, listed from least to most. Effort determines thinking, tool calls, turn time, and token use, and on the Claude API the default for this model is `high`. The order of the levels holds across Claude models. The quantity of thinking behind a given level does not necessarily hold, so `medium` on Claude Fable 5.2 may involve a different amount of thinking than `medium` on another model.